**We're on invoiced billing with Anthropic, so I assumed our new Linked billing app would be open to customers from day one. Why can only test users link to it?**

Invoiced billing, where Anthropic invoices your organization for API usage in place of prepaid credits, doesn't remove the testing stage. Every new Linked billing app in the Claude Platform OAuth beta starts in testing, and yours follows the same rules as any other.

Until the app is live, only people on its **Test users** list can link their organizations. Each of them must set a spend cap, the monthly limit on what your app can bill them, of $50 USD or less. To open the app to any eligible customer, publish it. With invoiced billing, it goes live at that moment.